In the nda-review skill of Anthropic's commercial-legal plugin, the one-way questionnaire is a set of three questions Claude asks about a unilateral NDA. Its answers do not settle the rating alone. Claude combines them with the team's playbook position to decide GREEN, YELLOW or RED. If the playbook takes no position on the fact pattern, the instruction is to flag YELLOW, the bucket for items needing a lawyer's eyes, and surface the questionnaire answers for the approver.